**Q: We're requoting rev C of a bracket we made last year at rev B, and the old CAD model is on file. In Claude for Manufacturing's rfq-to-quote skill, that counts as Path B, right?**

No, that line is path C2. Step 7 of rfq-to-quote, in Anthropic's Claude for Manufacturing plugin, builds an internal model of the customer's part for estimating. Path B applies only when the quote line has a drawing and a *different* part's model on file is named as the starting point, as in *"same as our PN-4402-A housing, 10 mm longer."* A new revision of a part the plant has already made does not qualify. It is handled as C2, where the model is built from the drawing in a new document.